Student agency, equity of access and environmental impact are among the six ethical tensions listed in AI Fluency for K-12 Educators, a Claude Academy course. Student agency asks who controls how AI is used: the student, the educator or the system. Equity of access asks who benefits from AI and who may be excluded due to access or resources. Environmental impact asks how the energy use, compute demand or scale of AI systems factors into an educator's ethical decisions.